**The file store passed its check, yet listing files fails**

An operator can have a working file store on a self-hosted Claude Managed Agents server and still see a file list request come back with status `400`. The preview Files API rejects every upload, list, read, download or use of a file when the request lacks one beta. Nothing else about the upload differs from the hosted service, so the fix is small: add `self-hosted-files-2026-12-09` to the request.